**How can I tell whether a Bedrock memory version was a new memory, an edit or a removal? I'd like a list of only the removals.**

Read the `operation` field. In Managed Agents memory stores on Amazon Bedrock (beta), every memory version records the kind of change in `operation`, whose value is `created`, `modified` or `deleted`. The List Memory Versions endpoint has a query parameter of the same name that returns only versions recording that kind of change. For removals, send this request:

```
GET /anthropic/v1/memory_stores/{memory_store_id}/memory_versions?operation=deleted
```

Versions whose `operation` is `deleted` have `content`, `content_sha256` and `content_size_bytes` set to `null`.